A Zoom REST API call may come back with a `401` or `403` status, or with one of three messages: "Invalid access token", "does not contain scopes" or "Access token is expired". These are described as the most common REST API forum failures by a troubleshooting document written for them. That document belongs to the rest-api skill of the partner-built Zoom plugin for Claude, published in the GitHub repository anthropics/knowledge-work-plugins, and its title is "Token + Scope Playbook (Invalid Access Token / Missing Scopes)".